# Annotated session: second install of self-hosted Claude Managed Agents

This walk-through follows an engineer starting the Docker Compose development stack for self-hosted Claude Managed Agents. The start has four steps: extract, create `.env`, bring the containers up, and check readiness.

```bash
tar -xzf <archive>.tar.gz && cd <archive>/compose
```

`<archive>` stands for the release archive's name without `.tar.gz`. On a previous install her umask was stricter than `022`, which removed the binaries' execute permission for other users, and the server container could not start them. The fix then was to set the umask to `022` and extract again. This time she confirms the umask before running `tar`.

Next comes `.env`, the secrets file that Compose reads from beside `docker-compose.yml`. It holds `CMA_PG_USER`, `CMA_PG_PASSWORD`, `ANTHROPIC_API_KEY`, `CMA_SERVER__API_KEY` and `CMA_STORE__CREDENTIALS_ENCRYPTION_KEY`, and a first run writes it with a heredoc that opens `(umask 077; set -C; cat > .env) <<EOF`. She has the file from the earlier run, so she keeps it and skips that command.

```bash
docker compose up --build -d
docker compose logs -f cma-server
```

She waits for a log line containing `msg="cma-server listening"` and presses Ctrl+C to stop following.

```bash
curl -s http://127.0.0.1:8400/cma-server/readyz
```

Her first call returns `"status":"degraded"`, which can happen for a few seconds while the server's first checks run. A second call returns `"status":"ready"`, and the server is up. Had `degraded` persisted, or had the answer been `"status":"not_ready"`, she would have moved on to troubleshooting.